Ana, a consultant, asks Claude to get rid of a pile of old newsletters and is told that an administrator has switched this off. She worries that inbox cleanup with Claude is over, and that her own delete key may be locked as well.

Neither is the case. When an administrator turns off mail deletion in Claude for Outlook by listing `mail.delete` in the manifest's `disabled_features`, Claude can still archive, file, flag, and draft mail. Ana can ask it to archive the newsletters or file them in a folder. She can also still delete mail herself in Outlook. She cannot approve a deletion by Claude, in any permission mode.

The reply she received is also the administrator's check. After the update reaches Outlook, the administrator asks Claude to delete a test email, and Claude replies that an administrator has turned off deleting.